An alarm clock that rattles on the spot is what Devon, a night-shift dispatcher, wants to post in Slack when a handover is due. The movement he means is the shake or vibrate effect in Anthropic's slack-gif-creator skill, a set of instructions and utilities Claude can load to build animated GIFs for Slack.

The skill produces a shake by offsetting the object's position with an oscillation. The offset comes from `math.sin()` or `math.cos()` applied to the frame index, the number of the current frame, so the clock swings back and forth as the frames advance. That offset can go on the x position, the y position, or both.

One more ingredient is recommended: small random variations added to the motion, which give the shake a natural feel. For Devon's clock, a sine offset on x plus a little randomness is the recipe.